An event planner is organizing a three-day conference with help from an AI assistant. Her flat checklist puts "sort out catering" next to "confirm the vegetarian count", and the big pieces of work are buried among the small ones. She wants the list arranged by size.

Saga — Project Tracker for AI Agents, a Claude marketplace plugin, organizes work in four levels:

```
Projects > Epics > Tasks > Subtasks
```

A project is the top level, epics sit beneath it, tasks sit beneath epics, and subtasks are the lowest level. For the planner, the conference is the project, catering is an epic, choosing the lunch menu is a task, and confirming the vegetarian count is a subtask. Every level has its own creation tool that the assistant can call: `project_create`, `epic_create`, `task_create` and `subtask_create`.